**I'm new to this. When I list the certificates on an MCP tunnel, what's the overall shape of the JSON I get back?**

The response of the Admin API's beta endpoint List Tunnel Certificates, `GET /v1/organizations/tunnels/{tunnel_id}/certificates`, is an object with two top-level fields:

- `data` is an array of `BetaOrganizationTunnelCertificate` objects, which represent the certificates.
- `next_page` is a string or `null`. As a string, it is an opaque cursor for the next page; it is `null` if there are no more results.

Although `next_page` is present, this list is not paginated, because a tunnel has at most two active certificates. The endpoint is deprecated, is superseded by `/v1/tunnels` on the Claude API, and will be removed after a migration window.